**What breaks if I delete `cache_control` from my Claude message thread setup?**

The thread keeps working, since the top-level `cache_control` is optional. Message threads, the Messages API beta (header `message-threads-2026-08-12`) that holds a conversation briefly on the server, still send only the new messages on each later turn without it. What you give up is prompt caching: with the field removed, nothing is cached unless you place cache breakpoints yourself. Leave it in to request caching on every turn, as in this Python SDK helper:

```python
thread = client.beta.messages.thread(
    model="claude-opus-5-6",
    max_tokens=1024,
    cache_control={"type": "ephemeral"},
)
```

Even with the field set, caching starts only once the full conversation, with `system` and `tools`, reaches the minimum cacheable length.